**Q: I've got a DCF number, a comps number and a deals number. How does the initiating-coverage skill boil those down to one price target?**

Step 5 (Valuation Reconciliation) of the Task 3 workflow in anthropics/financial-services builds a valuation summary table. It lists DCF (discounted cash flow) analysis, trading comps on NTM (next twelve months) figures, and precedent transactions, each with low, base and high per-share values and a weight. The weighted base values are summed into a weighted-average target, which is rounded to a price target. Upside equals price target / current price - 1. In the made-up example, base values of $46, $71 and $79 at 50%, 40% and 10% give $23.00, $28.40 and $7.90. These total $59.30, rounded to $59.00 against a $42.00 current price.